Runs of a project's scheduled tasks follow their own rule under automatic deletion of idle sessions in Claude Desktop on third-party (3P). The app deletes each run according to that run's own idle time, and it does so while the project is still in use. The exception is a deployment where project chats are on: there, the runs stay with the project's other tasks and aren't judged separately.